**`MAX_HELPERS` in the Claude Cookbook latency team**

`MAX_HELPERS` limits how many helper agents run at once in the Python Claude Cookbook notebook "Multi-agent teams under latency pressure and budgets" (September 18, 2026). The `create_subagents` handler counts only unfinished helpers against it, so a helper that is done frees its slot. Briefs that exceed the free slots are not spawned, and a note after the `spawned:` list in the tool result reports this to the lead agent.

```python
free = MAX_HELPERS - sum(not t.done() for t in helpers.values())
held = len(briefs) - len(spawned)
note = f" ({held} not spawned: at most {MAX_HELPERS} helpers at once)" if held else ""
return f"spawned: {spawned}{note}"
```